# Claude for Nonprofits: a timeline through October 2026

Claude for Nonprofits is Anthropic's offering for nonprofit organizations. Anthropic ties it to its status as a public benefit corporation, saying it has a responsibility to make its products accessible and useful to organizations working on the world's hardest problems.

**December 2025.** Anthropic launched Claude for Nonprofits with discounts of up to 75%. The launch included connectors for Blackbaud, Candid, and Benevity, plus a free AI Fluency course built with GivingTuesday.

**The year leading up to October 26, 2026.** Three plan changes followed. Nonprofit plans gained the same models as Anthropic's standard Team and Enterprise plans. The Team plan minimum dropped so that organizations with as few as two people qualified. Claude Code was added to nonprofit plans at no additional cost.

**September 2026.** During the United Nations General Assembly, Anthropic launched a discount of about 90% for verified nonprofits in low- and middle-income countries. It brought standard Team seats to $3 per user per month.

**October 26, 2026.** Anthropic released the Claude for Nonprofits plugin, a set of skills and connectors built with about 30 nonprofits. The plugin helps teams set up Claude responsibly with their organization's context and policies, supports fundraising from research through reporting, and takes on the operational work that stretches small teams.

**What was planned next.** On release day, Anthropic described the plugin as the first of several releases that it would continue to build with nonprofit organizations.